`principal` is a field on each API key returned by the Claude Admin API, and it names the identity the key acts as. Its value depends on the key type:

| Key type | `principal` value |
| --- | --- |
| Personal key | `{"type": "user_actor", "user_id": "user_..."}` |
| Service account key | `{"type": "service_account_actor", "service_account_id": "svac_..."}` |
| Workspace key | `null` |

A service account is a non-human identity whose ID starts with `svac_`.